**Key scopes needed to see who attested**

A Compliance Access Key with only `read:compliance_org_data` can read an organization's Security posture results from the Claude Compliance API, but it will not learn who made each attestation. That takes `read:compliance_user_data` or `read:org_audit`. Even with one of those scopes, the person can be missing: their account may have been deleted or be undergoing deletion, or the endpoint may not return attesters for the organization. When the person is returned, an ID starting with `user_` arrives as `user_id`, next to a `type` that is always `user_actor`. The field holding both, or `null`, is `attested_by`.